One Docker engine can carry two NVIDIA OpenShell gateways at once when one of them comes from Anthropic's claude-quickstarts repository. Three things keep that gateway separate from the other: the ports it uses, the compose project it belongs to and the label for its sandboxes are all its own. It is the Dockerized gateway of the openshell-policy quickstart, at `managed-agents/self-hosted-sandboxes/openshell-policy`.